A workspace that uses Enterprise Frontier Safeguards (EFS) must not be sent protected health information (PHI), which includes any individually identifiable health information. EFS, offered for the Claude API as the EFS ZDR data handling arrangement and in beta, is not a HIPAA-eligible service. The Business Associate Agreement (BAA) that an organization signs with Anthropic for HIPAA readiness does not cover it.